Can a client overturn a denial that the Claude Managed Agents server issued under `permission_policy: { type: 'auto' }` by approving the call afterwards? The confirmation flow does not cover such calls. A tool-use event showing `evaluated_permission === 'deny'` is not awaiting any decision, since the agent has been given an error tool result and the session is still running. Responding to it with `user.tool_confirmation` yields a 400. That event is meant for calls whose `evaluated_permission` is `'ask'`.